Can this eval even see the improvement we want? A developer about to iterate on a Claude-powered app against a fixed eval answers that question from the baseline, before changing anything. One figure describes how much measured difference is just noise on the target metric, a second gives the room between the baseline and the ceiling, and a third states the least gain that would change a decision. These are called the noise floor, the headroom, and the smallest improvement worth acting on.